A touring theater company adds venue staff to its Slack channels as guests for a few days per city. The production manager finds those threads crowded enough and wants Claude to stay silent until the visitors leave.

Claude Tag has a setting for this, called the guest policy, which sets what Claude does while a Slack guest is present. With the policy at `restrict`, Claude doesn't answer while a guest is in the channel. The company's developer can change it through the Claude Tag API, a beta available only to Claude Enterprise organizations, by sending `settings={"guest_policy": {"type": "restrict"}}` in a Python SDK update.

The change has a side effect to plan for. Changing a channel's guest policy can end Claude's running sessions in that channel. Changing it on a workspace can end running sessions in the channels that inherit it.